Cost-only measurement is the fallback for a Claude API workload that has no outcome check of any kind. Free wins, such as prompt caching, are measured on cost and gated by a manual before/after spot-check of a handful of real answers. That spot-check never clears a tradeoff lever such as effort, budgets or model choice, which stay unapplied proposals. A cost-only effort sweep remains useful: it runs the usual matrix of tasks and effort settings without a pass-rate column, and lays each task's outputs at each setting side by side.